Before her next sprint, a developer at a travel agency sketches three ideas for improving her agent's aim: cut each screenshot into four pieces, draw numbered lines over it, and try a different shrinking method.

Anthropic tested these techniques on internal evaluations and reported in its May 13, 2026 guide "Best practices for computer and browser use with Claude" (covering Opus 4.6, Sonnet 4.6, Haiku 4.5 and Opus 4.7) that it found no consistent uplift, though results may vary by situation. Splitting a screenshot into quadrants or regions and sending the tiles separately did not improve click accuracy. Overlaying a visual coordinate grid did not produce reliable gains. PIL LANCZOS, sips and other common resize algorithms produced identical results, so the guide says to use whichever is convenient for the stack.

The change that Anthropic rates highest in impact is pre-downscaling screenshots to fit API limits.